Oliver, a freelance web developer, copies code between his editor and a chat tab all day. A friend told him that Anthropic has a product for coding work, and he wants a lesson on getting it installed and a look at it being used.

The product is Claude Code, and the Claude Academy course "Building with the Claude API" covers it in the module "Anthropic apps - Claude Code and computer use". The module begins with a lesson called Anthropic apps. Claude Code setup comes next, which matches his first goal, followed by Claude Code in action, which matches his second. The final lesson is Enhancements with MCP servers, where MCP means Model Context Protocol, the topic of the preceding module. Oliver finds all four lessons at academy.claude.com.